# Troubleshooting: `/desktop` or `claude --desktop` isn't available in Claude Code

**Symptom:** The `/desktop` command, which moves a Claude Code CLI session into the Claude Desktop app, can't be used. The same checks apply to `claude --desktop`, which opens Desktop on the current directory from the shell without starting a terminal session.

**Check the platform and version.** The command works on macOS, Windows, and Linux outside WSL.

| Situation | Requirement |
| - | - |
| ARM64 Windows | Claude Code v2.1.334 or later |
| Linux | Claude Code v2.1.335 or later, plus a graphical desktop |
| Claude Console account or API key | v2.1.347 or later, or v2.1.339 or later with feature-flag fetching on |
| `--desktop` flag | v2.1.285 or later, plus every requirement of `/desktop` |

Meeting the flag's own minimum is therefore not always enough. A Linux machine on v2.1.300 is past v2.1.285 but still below the v2.1.335 that Linux needs.

**Check where the terminal runs.** On Linux, the command isn't available in Docker, over SSH, or in a background session, whatever the version.

**Check how requests are routed.** When you sign in with a Console account or API key, the command isn't available through an LLM gateway. It also isn't available on a third-party provider or in a Claude apps gateway session.

**Resolution:** Update Claude Code when a version minimum is the cause. On Linux, run the command from a terminal in a graphical desktop, outside WSL, Docker, SSH, and background sessions. The gateway and provider limits are not version requirements, so updating to one of the versions above doesn't lift them.